"Does Anthropic train on my data?" is a common question from customers looking at Enterprise Frontier Safeguards (EFS), the Zero Data Retention offering that is now in beta. Explicit permission is the condition that settles it. Without that permission, Anthropic does not use enterprise data to train its Claude models.